A music school's practice-planning assistant has a C# web app and a Go scheduler, both on the Claude API's beta message types. Each has one generic function that builds a message of any role and fills in two optional beta properties, `ClearAt` and `OutputConfig`. After the SDK upgrades, the generic message type has neither.

In the C# SDK v13 and the Go SDK v2, the versions for API version `2026-10-21`, `BetaMessageParam` is a union of `BetaUserMessageParam`, `BetaAssistantMessageParam`, and `BetaSystemMessageParam`. `ClearAt` and `OutputConfig` belong to `BetaSystemMessageParam`. The fix is to give system messages their own code path, set the two properties there, and leave them out when building user and assistant messages.

The Go scheduler has a rename to make as well. The `BetaMessageParamClearAt` type and its constants now have names that start with `BetaSystemMessageParamClearAt`.